Picture a turn in which Claude issues 15 tool calls in parallel and the application returns 15 results, adding 30 blocks. Counted individually, they would exceed the 20 positions that prompt caching checks behind a `cache_control` breakpoint. On the Claude API those blocks use only two positions, so they alone do not put the prior request's cache entry out of reach. The lookback window treats a run of consecutive `tool_use` blocks as one position and a run of consecutive `tool_result` blocks as another.